**Untrusted input: six kinds a webpage returns**

Untrusted input, for an agent built on the beta browser toolset in the Claude Python or TypeScript SDK, means everything a page sends back. Six kinds are worth naming: page text, screenshots, console entries, network entries, tab titles, and download names. The list is illustrative, since the rule covers whatever a webpage returns, and the short or technical-looking items get the same caution as the visible text.